**Claude Enterprise seat migration: what stays the same**

The Claude Enterprise seat migration, which converts Standard and Premium seats to Claude Enterprise seats, keeps the same org and the same account. No new org is created. The organization ID and UUID are unchanged, as are all user accounts and sessions, single sign-on (SSO) and domain verification, conversations, projects and memories, Compliance API access and keys, admin roles and permissions, and feature/capability toggles.